**Q: Can I narrow Anthropic's compliance review cases down to one user profile? If so, will each result contain only that profile's messages?**

You can narrow them, but the results aren't always exclusive to that profile. In the Claude API, the beta List Review Cases endpoint (`GET /v1/compliance/review/cases`) takes a `user_profile_id` query parameter. A case matches when one of its flagged messages has that `user_profile_id`, and it still matches if it also holds messages from other user profiles. Check each entry in the case's `transcripts` array to see which profile a message belongs to.

Two edge cases matter. Once the `user_profile_id` on a case's messages is null, the case stops matching the filter. If the ID matches no case that your key can reach, the response contains no cases.